**Q: I'm new to the Anthropic Python SDK. I got `tool_runner` working, but how do I make it stream?**

Add `stream=True` to the same call you already have. The tool runner (beta) is the helper that runs your tools and loops through requests to Claude, and in Python its streaming switch is just another keyword argument. Here `calculate_sum` is a tool you defined with the `@beta_tool` decorator:

```python
client = anthropic.Anthropic()

runner = client.beta.messages.tool_runner(
    model="claude-opus-5-6",
    max_tokens=1024,
    tools=[calculate_sum],
    messages=[{"role": "user", "content": "What is 15 + 27?"}],
    stream=True,
)
```

Once that flag is set, iterating the runner gives you `BetaMessageStream` objects, and you loop over each of them to read that turn's events.